Tooling written for the open C2SP tlog-tiles specification can parse what the Access Transparency transparency log (beta) serves, since its checkpoints, tiles and entry bundles match that wire format exactly. Below the Compliance API base `https://api.anthropic.com/v1/compliance/transparency_log/`, pick the path by what you want:

- The newest signed statement of the log's size and root hash: `GET /checkpoint`
- The public keys that check its signatures (the verifier key set): `GET /keys`
- A tile of Merkle hashes: `GET /tile/{level}/{index}`
- The leaf bytes of committed events, as an entry bundle: `GET /tile/entries/{index}`